**Configuration review: a gateway token and Claude Code feature flags**

A teammate proposes this shell setup for macOS and Linux, so that Claude Code sends its requests through the company's LLM gateway. No API key is configured anywhere in the setup.

```bash
export ANTHROPIC_BASE_URL="https://gateway.example.com"
export ANTHROPIC_AUTH_TOKEN="your-gateway-token"
claude
```

The proposal includes a note for users: "If a feature that Anthropic just turned on is missing, restart Claude Code."

**Review comment.** The note describes the ordinary case correctly. Claude Code enables some features through feature flags fetched from Anthropic, and after Anthropic turns one of these flag-gated features on, the first session that follows can lack it. A session that fetches the flags saves them on the machine, which is why a restart usually helps.

This configuration is one of the exceptions, because it combines three conditions:

- Authentication uses `ANTHROPIC_AUTH_TOKEN`.
- There is no API key.
- `ANTHROPIC_BASE_URL` points at a host other than Anthropic's.

Under all three together, Claude Code has no credential to fetch feature flags with. The second session, and the ones after it, also start without freshly fetched flags, so the restart advice shouldn't be promised to users of this setup.

Please reword the note to say that flag-gated features can stay missing after a restart with this gateway configuration. If the same setup is going into our pipelines, mention the other known example as well: an environment that is clean on every run, such as a CI container, also starts later sessions without freshly fetched flags.